**Keys that only change the screen, and keys that reach the agent**

The terminal view of `ant beta:sessions connect <session-id>`, the `ant` CLI command for attaching to a Claude Managed Agents session, has two classes of keys. Sorting them this way tells you what is safe to press while an agent is working.

*Display and editing only:*

- Ctrl+O switches detail on or off: tool inputs and results, token usage and status events. Launching with `--verbose` or `-v` turns it on from the first screen.
- PgUp and PgDn move through the transcript. Going up suspends live following until you press End.
- Alt+Enter and Ctrl+J put a line break in the draft and send nothing.

*Sent to the session as events:*

| Action | Event |
|---|---|
| Enter | `user.message` |
| Esc | `user.interrupt` |
| Answering **Allow tool call?** | `user.tool_confirmation` |

Esc deserves care, because many terminal programs use it to dismiss things. Here it interrupts the running agent.

The approval prompt has no key that summons it. It takes over the input line when a tool call is waiting, which happens under the `always_ask` permission policy, or under `auto` when no determination was made. Suppose the agent asks to run a command against the wrong directory. **Yes** permits the call and **No** refuses it. **No, and tell the agent why** refuses it and lets you type something like "use the staging directory", which travels as the `deny_message` of the `user.tool_confirmation` event.